Priya reviews backend changes in Claude Code and wants her own keys for the panel that `/diff` opens in fullscreen rendering. She has opened `~/.claude/keybindings.json` with `/keybindings`, but she is unsure which block each shortcut goes in.

Every binding block names a context, the part of the app where its keys apply. The diff panel actions are split across two. `app:cycleDiffBase` belongs to `DiffPanel`, a context that is active while the panel is open. The other five are `Global`: `app:toggleReplTab`, `app:diffFileListUp`, `app:diffFileListDown`, `app:toggleDiffNoiseFilter` and `app:toggleDiffPreSession`.

```json
{
  "bindings": [
    {
      "context": "DiffPanel",
      "bindings": {
        "ctrl+y": "app:cycleDiffBase"
      }
    },
    {
      "context": "Global",
      "bindings": {
        "ctrl+q": "app:diffFileListDown"
      }
    }
  ]
}
```

The three `toggle` actions reach only Claude Code's earlier panel, which `/diff` opens once the `cc-plugin-diff` mod is disabled in `/plugin`.